**An `error` event after a partial strict tool call**

An `error` event on a stream can be how a schema mismatch ends on models later than Claude 5.5, when part of a strict tool call has already been sent. Otherwise, such a response can stop with `schema_enforcement_failed`. These mismatches are rare. On a Claude API message thread (beta header `message-threads-2026-08-12`), handle both forms alike: execute none of the tool calls in that response, and don't continue the thread from it, whether or not the API stored the response.